**Q: I run a small business and I'm terrible at writing prompts. Am I right that the AI Agents for GoHighLevel plugin can write one for my AI receptionist, or improve the one I have?**

Yes on both counts. The plugin's `write-agent-instructions` skill writes, improves or changes the instructions of an agent for a business, with "instructions" meaning the agent's prompt. It applies to an AI chat bot, an SMS bot, a phone agent or an AI receptionist, so yours is covered. The skill is meant for use when someone asks to write a prompt or instructions for a bot. It is one of eight skills in AI Agents for GoHighLevel, a MakeBox plugin listed in the Claude plugin marketplace.